Students in a programming course share one group repository, and any of them can change its `CLAUDE.md`. A lab assistant built on the Claude API pastes that file into the opening user message so that Claude knows the project's conventions.

The test to apply is whether the user would expect Claude to trust the file. For a `CLAUDE.md` or `AGENTS.md` that other people can edit, or for stored memory, the answer may be no. The risk is indirect prompt injection: instructions planted in content that Claude is given to read.

When the answer is no, the text reaches Claude only inside a `tool_result` block, the block that returns a tool's output. That holds for the first version as well as later ones. The text stays out of system messages and out of the text of user messages, and new conversations keep it out of `system`.